**What will I actually be able to do after finishing AI Fluency for Scientists?**

The Claude Academy course AI Fluency for Scientists (beta) names three abilities you should have by the end. First, you can get help analyzing sensitive data while keeping the data itself unshared. Second, you can request answers that are checkable, meaning the code, the assumptions and the sources are all shown to you. Third, you can hand an entire workflow over to an AI and then test whether the result deserves your trust.